**Q: Logged in, still the wrong account**

*`ant auth login` succeeded, yet `terraform plan` with the Anthropic provider behaves as if I'm using some other credential. My shell startup file exports an old `ANTHROPIC_API_KEY`. Related?*

Yes, that export explains it. Every `ant auth login` makes its profile the active one, and the Anthropic Terraform provider finds the active profile on its own, so a terminal session needs no variable at all. The provider checks credentials in a fixed lookup order, though, and a variable that comes earlier in that order, such as `ANTHROPIC_API_KEY`, beats the login. Unset it and run the plan again:

```bash
unset ANTHROPIC_API_KEY
```

Removing the export from your startup file keeps new shells on the login for the Claude API too.